**Q: Say the enterprise-search plugin only turns up an old chat mention of something. What is Claude meant to tell me?**

The knowledge-synthesis skill of Anthropic's enterprise-search plugin (anthropics/knowledge-work-plugins) treats old data, an informal source or conflicting signals as low confidence. Its example has Claude report what it found, say that no formal decision document turned up, warn that the information may be outdated, and suggest checking with the team. In it, ~~chat is a placeholder for the connected chat tool:

```
I found a reference to an API migration discussion from three months ago
in ~~chat, but I couldn't find a formal decision document. The information
may be outdated. You might want to check with the team for current status.
```